**Q: My plan is a small script that converts our Claude API JSON payloads into HCL for Anthropic's provider. Any catch?**

Yes: a field-for-field conversion can produce the wrong shape, because resources in the `anthropics/anthropic` Terraform provider (in beta) don't always match Claude API request bodies. An agent's `tools` entries, for instance, are keyed by type in Terraform, as in `{ agent_toolset_20260401 = {} }`.

Take the arguments from the provider's own reference instead. Each resource has a page on the Terraform Registry, and the same kind of reference sits in `docs/resources/` in the `anthropics/terraform-provider-anthropic` GitHub repository. That repository's `examples/` directory holds working configurations, which make a better starting point than an API payload.